The check `evaluated_permission === 'ask'` is the gate for sending tool confirmations in Claude Managed Agents. It reads the outcome recorded on the tool-use event instead of the permission policy the developer configured. One condition then covers both sources of pending calls: tools set to `always_ask`, and calls under `auto` for which the server reached no determination. Inside a TypeScript handler for tool-use events:

```ts
if (event.evaluated_permission === 'ask') {
  // send user.tool_confirmation with tool_use_id: event.id
}
```